**Claude Approvals policy enforced, check required in GitHub. Which policy settings still let a PR merge with no human review?**

Seats are the approvals that a Claude Approvals rule asks for, and several seat-related settings leave an opening:

- `seats: 0` asks for nobody.
- `seats: 1` can be filled by the pull request's own author.
- A `from` list, which says who can fill a seat, may admit bots.
- A machine user, meaning a user account that a script or an agent drives, can count as a person.
- A `reuse` setting can keep seats after a push.

These aren't the only causes: files that no rule covers get a neutral result, which GitHub counts as passing. To ask for one non-author, use `seats: [{ count: 1, from: [humans, "!pr/authors"] }]`, and exclude any machine user by login.